Tokens in a Claude Managed Agents (beta) multiagent session are priced by the model that the working agent runs on. Reading done by a Claude Haiku 5.5 worker is billed at Claude Haiku 5.5 rates, even though a coordinator on a larger model requested it. The worker likewise follows its own `system` prompt and uses its own `tools` and `model`. All of this holds because a roster entry, an item in the coordinator's list of agents it can delegate to, only points at another agent and does not redefine it.